Two branches of a translation bureau each run a Claude Enterprise MCP (Model Context Protocol) tunnel, and both are about to expose a glossary server. One branch kept the certificate generated during installation. The other swapped in a certificate that lists its hostnames individually. Do both have certificate work ahead?

Only the second branch does. Adding a route, which maps a name to an internal server, introduces a new hostname, and the proxy's server certificate has to cover it. The certificate from the tunnel's setup component is a wildcard certificate, and a wildcard certificate covers the route's new hostname, so the first branch moves on to mapping the name.

Any other kind of certificate has to be renewed with one that also covers the new hostname. The second branch does this renewal as the first step of adding the route, keeping its existing hostnames covered.